`TryPick*`, `Switch`, and `Match` are unchanged in v13 of the Claude API C# SDK (API version `2026-10-21`) and remain the way to tell the variants of a union apart. What does change is code that reads a required one-value `Type` directly. The enum it was compared with is gone, so compare the string:

```csharp
// v12
if (message.Type.Value() == BetaManagedAgentsAgentMessageEventType.AgentMessage) { }

// v13
if (message.Type.GetString() == "agent.message") { }
```